Priya, an IT administrator at a logistics company, keeps a spreadsheet of what each staff role in her Anthropic organization may do, and it goes stale within weeks. She wants her Go tool to read that information directly.

The Anthropic Go SDK (anthropic-sdk-go) covers this with the beta method `client.Beta.Organization.RBACRoles.Permissions.List`. RBAC stands for role-based access control, and the method lists the permissions of one RBAC role. It takes a context, the role ID and a query value, and it calls GET /v1/organizations/rbac_roles/{rbac_role_id}/permissions.

```go
var query anthropic.BetaOrganizationRBACRolePermissionListParams
page, err := client.Beta.Organization.RBACRoles.Permissions.List(ctx, rbacRoleID, query)
```

The result is a `*pagination.PageCursor[anthropic.BetaRBACRolePermission]`, a page of permission objects. `List` is the only method on this Permissions resource, so Priya's tool can read a role's permissions through it but cannot add or remove any.